Tobias maintains three client websites from one laptop. When he opens the session list at claude.ai/code, the entries all look like `myhost-graceful-unicorn`, and he keeps a sticky note to remember which belongs to which client.

Those names come from Claude Code's Remote Control server mode (`claude remote-control`), which makes local sessions reachable from a browser or phone on Pro, Max, Ultra, Team, and Enterprise plans. With no explicit name, it generates one whose prefix defaults to the machine's hostname. The `--name` flag sets a custom title that shows in the list:

```bash
claude remote-control --name "Bakery site"
```

If he prefers generated names with a recognizable start, he can change the prefix:

```bash
claude remote-control --remote-control-session-name-prefix bakery
```

Setting the `CLAUDE_REMOTE_CONTROL_SESSION_NAME_PREFIX` environment variable has the same effect. The prefix applies only when no explicit name is set.